A quality assurance director at an education technology company is wary of automated security output reaching her developers unchecked. She asks whether anyone looks at the results before her team is told to change code.

For Chainguard's Mythos vulnerability hunting, offered through Claude Marketplace, the answer is yes. A Chainguard engineer reviews and approves every fix and every report before it reaches a customer, a step Chainguard lists as "Human review on every fix." The work still begins with Mythos hunting for exploitable vulnerabilities in a live build of the application, and findings are replayed until they reproduce, but nothing is delivered without that engineer's approval. The director can tell her developers that each recommendation they receive from Chainguard has passed a person at Chainguard first.